**Q: We've already decided our project needs several AI agents working together. Has Anthropic written anything on how to organize them?**

Yes. On April 10, 2026, Anthropic published a Claude Platform article titled "Multi-agent coordination patterns: Five approaches and when to use them." It is written for teams in your position: those that have settled on a multi-agent system and now need to decide which coordination pattern fits their problem. The article examines the mechanics and limitations of five patterns, their trade-offs, and when to evolve from one to another. It follows an earlier Anthropic post on the prior question, namely when multi-agent systems provide value and when a single agent is the better choice.